**Q: For the Zoom Virtual Agent campaign setup, I assume the API key goes in the script URL as a query parameter. Correct?**

No. The Campaign-First Pattern in the partner-built Zoom plugin (GitHub repository anthropics/knowledge-work-plugins) puts the key in an attribute of the script tag, named `data-apikey`, and the `src` URL has no query string:

```html
<script data-apikey="YOUR_API_KEY" src="https://us01ccistatic.zoom.us/us01cci/web-sdk/zcc-sdk.js"></script>
```

That one tag loads the web SDK file `zcc-sdk.js` and supplies the key. `YOUR_API_KEY` is a placeholder, so replace it with your own key. In the plugin's example, a second script block follows this tag and holds the code that listens for the `zoomCampaignSdk:ready` event.